Misclassification-prone edge cases are ticket types that a Claude-based support router, such as one calling `claude-haiku-5-5` through the Claude API, might label incorrectly. Three are common: the customer asks for something only implicitly, the customer's emotion overshadows what they actually want, or one ticket raises several issues. For each, consider writing explicit instructions or examples into the classification prompt that show how Claude should handle it. The list is not exhaustive, and a particular deployment might have further edge cases unique to its situation.